Seven parts, arranged in teaching order, make up a history or social studies plan as `references/social_studies.md` defines it. A teacher starts with "At a glance", then meets "Compelling & supporting questions" and "Lesson goals & background for the teacher". The middle holds "Source set (2 sources)" and "Lesson sequence", and the plan ends with "Exit ticket" and "If you adapt this lesson". The file belongs to the `k12-lesson-plan-creation` skill in anthropics/k12-teacher-skills.